**Welcome note for a new engineer: Claude Code in our CMEK organization**

You'll be working in a Claude Enterprise organization that uses CMEK, meaning customer-managed encryption keys. Here is how that affects your first week with Claude Code.

Start in the terminal. Claude Code on the CLI is encrypted with our key, and that includes message content. One exception matters if you route traffic through an LLM gateway or proxy, which is what a custom `ANTHROPIC_BASE_URL` does: CMEK then does not apply to Claude Code's operational telemetry. To stop that telemetry, set this variable before launching Claude Code:

```bash
export DISABLE_TELEMETRY=1
```

If you prefer Claude Code Desktop, expect it to be unavailable unless an owner has acted, because CMEK organizations have it off by default. An owner can enable it for local sessions on the **Claude Code** page under **Organization settings** in claude.ai, at claude.ai/admin-settings/claude-code.

Don't wait for Code Review to comment on your pull requests. It is off under CMEK and does not run on them.

Keep in mind that the skills and plugins you install arrive unscanned. Skill and plugin security scanning is off, and nobody in the organization can switch that setting on. Encryption is a separate matter from scanning, and plugin versions in the Plugins API do use our key. For each version, it covers these items:

- the display name and description
- the version number and release notes
- the files
- the list of components, such as skills and commands